**What has to exist before Claude can operate a desktop**

Something must let a user kick off a task, so a custom computer use setup needs an API or UI. That input starts an agent loop, which talks to the Claude API and carries out the `tool_use` results. The loop relies on your code for the tool's actions, and those actions need a suitable virtualized or containerized environment to run in. To begin with all four parts already assembled, use the reference implementation intended for getting started: `computer-use-demo` in GitHub's `anthropics/claude-quickstarts` repository.